**A teammate asks which tunnel release is installed**

When a teammate wants the release number of your Claude Enterprise MCP tunnel, the value to give them is the Helm chart version, because releases of the tunnel stack are listed by that number. Provided that the stack was installed with `helm`, one command displays it:

```bash
helm list -n mcp-tunnel
```

Read the chart version from the output and look it up among the listed releases.